An escape-room hint bot hides Claude's reasoning from players. Its developer worries that hidden reasoning is lost between turns, so he considers turning the visible text back on, and he has started trying to decode a long string in each reply to check what it holds.

Neither step is needed. The string is the `signature` field of a `thinking` block, and it holds Claude's full thinking in encrypted form. When the block is sent back, the Claude API uses the signature to verify that Claude wrote the block and to restore the reasoning on later requests.

The signature is the same for every value of `display`, so `"omitted"` carries the same signature as `"summarized"`. It is also opaque: code shouldn't parse it or depend on its length. The bot should store the block whole and return it unchanged.